**`create_message` content in a compliance review item**

`create_message` is the `content` type inside `details` of type `message`, in an item returned by `GET /v1/compliance/review/items/{item_id}`, the Claude API's beta Compliance API endpoint. It has two parts: `request`, the `POST /v1/messages` request body, and `response`, the model's `Message`. Both leave out thinking blocks and unpublished fields. For a user's message from an Anthropic app such as Claude Code, `system` is a placeholder. `response` is null when no response was stored, for example because the client disconnected.